**Create a workspace from Python and attach a cost center?**

*Need to script workspace creation for our Claude Console org. Finance wants a cost center on each one. Possible?*

Yes. The Admin API's workspace create call accepts `tags`, which hold your own metadata. In the Python SDK (`anthropic>=1.1.0`, beta namespace `client.beta.organization`):

```python
TEAM = "research-20260826-180659"
workspace = client.beta.organization.workspaces.create(
    name=TEAM,
    tags={"team": "research", "cost-center": "4711"},
)
print(workspace.id, workspace.name, workspace.tags)
```

The tags come back on every read of the workspace, so a later script that reads the workspace sees `cost-center` without consulting a separate spreadsheet. Build `client` with an admin credential, such as an `org:admin` OAuth profile or an Admin API key; keys scoped to a single workspace can't call the Admin API.